Editors at a sports newsroom want to redirect a long-running research agent, for example with "cover only last season". The engineer intends to build it on Managed Agents with Claude Opus 5 and is comparing cloud platforms.

The redirect is a mid-conversation system message. In Managed Agents it is sent as a `system.message` event, which applies to that turn and all later ones; the agent's own `system` field cannot change during a session. Platform support for the feature differs:

| Platform | APIs listed as available |
| --- | --- |
| Claude Platform on AWS | Messages API, Managed Agents |
| Amazon Bedrock (bedrock-runtime) | Messages API (InvokeModel only, not Converse) |
| Claude Models on Google Cloud (Google managed) | Messages API |
| Microsoft Foundry (hosted on Anthropic or on Azure) | Messages API |

Among these options, Claude Platform on AWS matches the plan. On the others, the engineer would append a `role: "system"` message to `messages` instead.